**Why some sessions have no summary in a Claude smart report**

If a session gets no summary in a smart report, one cause is that Claude identified it as involving a restricted topic. Sessions about subjects such as health, union activity, or political views can still be used in the report's aggregate analysis, but that is their only use. Personal conversations go further: the report includes neither their individual sessions nor names. The behavior comes from a permanent privacy guardrail in smart reports on Claude Enterprise plans, so admins have no option for switching it off.